**Q: Our ad dashboard shows far more conversions than the CRM shows leads. Something must be broken, and I'd expect growth-pulse to tell me which number is the real one. Correct?**

No on both counts. The growth-pulse skill in Anthropic's Small Business plugin has a rule called "attribution honesty." It holds that ad platforms report the conversions they claim while the CRM reports the leads it received, that these rarely agree, and that the gap is not a bug. Claude is told to report both numbers and name the gap rather than pick the flattering one.

Mailchimp's attributed revenue falls under the same rule. The skill treats it as Mailchimp's claim, reports it as the email channel's own number, and never folds it into a single blended figure.